For streamlined operations, a user may want to create a business process automation and then deploy it by giving commands in natural language. A Claude marketplace listing claims this ability for its plugin, in these words: "Build and deploy sophisticated business process automations using natural language commands for streamlined operations." The plugin described there is Workato.